Understanding where users engage with a connector means comparing its tool calls product by product. An owner of a connector published in Claude's directory can make that comparison across Claude, Claude Code, Cowork and more. The per-product usage breakdown is part of the Claude connector observability dashboard, which Anthropic announced on June 8, 2026 and released that day as a public beta.